**Policy updates with Claude versus a traditional ML moderation system**

Claude handles changes or additions to content moderation policies without extensive relabeling of training data. A traditional machine learning (ML) approach behaves differently: once it has been established, altering it is a laborious and data-intensive undertaking. As a product or its customers' needs evolve, this difference matters. Expecting moderation policies to change over time is a key indicator for building on Claude.